Fatima administers a headless Linux server where the MCP Inspector keeps its credentials in a file. She needs to know where that file is, and she would like it on a different disk.

The path of the MCP Inspector's file secret store comes from `MCP_INSPECTOR_SECRET_FILE`. When that variable is not set, the default depends on `MCP_STORAGE_DIR`, the storage directory setting. If `MCP_STORAGE_DIR` is set, the file is `secrets.json` inside it. Otherwise it is `~/.mcp-inspector/secrets.json`.

To move only the secrets file, Fatima names the path directly:

```bash
MCP_INSPECTOR_SECRET_FILE=/data/inspector/secrets.json mcp-inspector --tui
```

Setting `MCP_STORAGE_DIR=/data/inspector` instead would give the same secrets path and would also relocate the OAuth state file to `/data/inspector/oauth.json`. The web, CLI, TUI and `mcpdo` clients all read `MCP_INSPECTOR_SECRET_FILE`.